**Where to get embeddings for a Claude RAG system**

A retrieval augmented generation (RAG) system that answers with Claude from a knowledge base can use embeddings to find relevant documents, and some projects want an embedding model tailored to one domain or one customer. An expected answer in the evaluation questions of the Claude Cookbook's RAG guide, published July 2, 2024, addresses both needs. It names a provider with domain-customized models and bespoke fine-tuning for individual customers, and identifies it as the one Anthropic recommends: Voyage AI.